**I worry that sending a Claude Code session to the background with `/bg` drops the flags I launched it with. Does it lose my MCP config and fallback model?**

Not since Claude Code 2.1.143. That release made `/bg` preserve `--mcp-config`, `--settings`, `--add-dir`, `--plugin-dir` and `--strict-mcp-config`, so backgrounded sessions keep their MCP servers and settings across respawn. Two more flags are preserved by both `/bg` and `←`-detach. Keeping `--fallback-model` means backgrounded workers degrade to the fallback model on overload instead of hard-failing. Keeping `--allow-dangerously-skip-permissions` means the forked worker still has bypass-permissions available in its Shift+Tab cycle.